**Wanting the strongest level and an instant start**

A beekeeping advice app looks up hive records with tools, and its developer wants two things from Claude Sonnet 5.5: the highest effort level, and replies that begin without a thinking phase. The two can't be combined.

Running without up-front thinking is done with this setting:

```text
thinking: {"type": "between_tools"}
```

It's accepted at `high` effort or below. At `xhigh` and `max`, `between_tools` isn't accepted and the request returns a 400 error, so up-front thinking can't be turned off at those levels. Thinking and replies also get much longer there.

To use `between_tools`, the app has to stay at `high` or lower. The `xhigh` and `max` levels are best reserved for work where the developer has measured a quality gain.